**Why a sandbox proxy port in a repository's settings can be ignored**

A custom sandbox proxy port written in `.claude/settings.json` or `.claude/settings.local.json` does not always take effect in Claude Code. Project and local values are skipped if `strictAllowlist` is on, if a domain is denied by managed settings or `--settings`, or if `allowUnsandboxedCommands` is `false` in managed settings. A `false` passed through `--settings` has the same effect unless managed settings set that key to `true`. User settings (`~/.claude/settings.json`) or managed settings avoid this, and with `allowManagedDomainsOnly` set only managed settings count. These limits cover both `sandbox.network.httpProxyPort` and `sandbox.network.socksProxyPort`.